**Textbook passage: what remembered reasoning costs in a long conversation**

Consider a small inventory agent built on the Claude API. A clerk asks whether an item is running low, and later asks what to reorder. With thinking, the feature in which Claude reasons before it answers, the agent can reason between its tool calls and keep that reasoning from the first turn to the second. Keeping it has consequences for space and for money.

Space comes first. Thinking counts against the context window, and the rule for which earlier thinking blocks are kept belongs to each Claude model. A kept block is counted as input at the length of the full thinking, not of its summary. A block that the API strips or drops isn't billed.

Suppose Claude Opus 5.5 receives a 2,000-token prompt, thinks for 3,000 tokens, and writes a 500-token answer. At $20 per million output tokens, the thinking costs $0.06. On the following turn, those 3,000 tokens return as input, together with the prompt and the answer.

Prompt caching reduces the cost of this repetition by billing earlier turns, thinking included, at the model's cache read rate. The two features interact, however, because certain changes invalidate the cache when thinking is in use. Holding the thinking settings constant keeps the cache matching.

Thinking block clearing takes the opposite approach and removes blocks from earlier turns. It has two costs. Claude loses the cleared reasoning, so the inventory agent gives up what it worked out before, and the cache misses from the first cleared block onward.